The dsar-response skill in Anthropic's privacy-legal plugin carries a warning for users to read before pasting a Data Subject Access Request (DSAR), because the request will contain the data subject's personally identifiable information (PII). Users are told to confirm that their session and output storage meet their data-handling requirements, to redact anything they don't need, such as ID attachments or unrelated email threads, and not to store the subject's name in filenames.